Study Description is the fourth row of the Synopsis table that the clinical-trial-protocol skill, in Anthropic's anthropics/healthcare GitHub repository, asks Claude to produce. The skill specifies a summary of 3-5 sentences that covers six things: the study purpose, the population, the intervention or interventions, the comparator if one is applicable, the primary outcome, and a hypothesis statement.